The anthropics/k12-teacher-skills repository on GitHub, which holds the agent skills included with Claude for Teachers, has four skills. They are `k12-lesson-plan-creation`, `k12-lesson-differentiation`, `k12-lesson-prep` and `k12-check-for-understanding`. In that order, they build a lesson plan, adapt an existing lesson into tiers, help a teacher prepare a lesson already in hand, and build a short formative check for a math standard.